A lab technician is assembling prompts to measure whether his instrument-log skill activates, and half his list is one-liners asking Claude to open a file. He wonders whether they are worth keeping.

Anthropic's skill-creator skill, in the claude-plugins-official GitHub repository, says they are not. Trigger eval queries, the prompts that test a skill's description, should be substantive enough that Claude would actually benefit from consulting a skill. It calls simple queries like "read file X" poor test cases, because they won't trigger skills regardless of description quality. The reason it gives, for Claude generally and with no model version named, is that Claude only consults skills for tasks it can't easily handle on its own. The technician should replace the one-liners with complex, multi-step or specialized requests, which skill-creator says reliably trigger skills when the description matches.